`/phone/users/{userId}/settings/{settingType}` is the Zoom Phone API path for a user's shared access settings. The path identifies the user and the setting type. The Phone reference of the partner-built Zoom plugin lists three methods on it under the Users tag: `POST` adds a shared access setting, `PATCH` updates one, and `DELETE` deletes one.

```
POST   /phone/users/{userId}/settings/{settingType}   addUserSetting
PATCH  /phone/users/{userId}/settings/{settingType}   updateUserSetting
DELETE /phone/users/{userId}/settings/{settingType}   deleteUserSetting
```